`hosting/modal/modal_app.py` is the script that deploys the research agent from Anthropic's claude-cookbooks repository to Modal. It is run from the `claude_agent_sdk/` directory:

```bash
cd claude_agent_sdk/
python hosting/modal/modal_app.py
```

The script builds the Dockerfile remotely on Modal, using `claude_agent_sdk/` as the build context, the same context as the local build. It then starts a sandbox running `serve` and prints a tunnel URL.